**I always read the plan carefully, so it'll show me any existing Claude Tag values that my first apply overwrites, won't it?**

It won't. The plan from the Anthropic Terraform provider warns that the apply clears settings, but it doesn't list the stored values, and they can't be recovered afterward.

When the first apply clears omitted settings (`enabled`, `instructions`, `model`, `environment_id`, `guest_policy`) depends on the resource. For `anthropic_beta_claude_tag_slack_workspace` it always does. For `anthropic_beta_claude_tag_slack_channel` it does if the channel is already set up in Claude Tag. Import the channel or workspace into Terraform before that apply, which lets you see the values and keep them. The Claude Tag API is in beta and limited to Claude Enterprise organizations.